A workshop attendee has the phase 3 todo app from Anthropic's anthropics/cwc-workshops repository and wants to see an AI agent check it, then watch it catch a real fault.

The Verifiable React README suggests three steps. Start the app with `bun run dev`. Next, tell an AI agent or Playwright to open `/verify`, run the manifest call, pick a unit, navigate to its route and confirm the verdict:

```js
window.__verify.manifest()
window.__verify.current().verdict === 'PASS'
```

Finally, break something, for example by removing `data-verify-total` from `TodoApp.tsx`. The `dom-contract` and `counts-add-up` checks then fail with a precise diagnosis. The failure appears in three places: the dashboard, the output of `bun run verify`, and `window.__verify`.